Which issuer gets registered with Anthropic depends on how Google Kubernetes Engine (GKE) pods obtain their tokens for Claude API Workload Identity Federation (WIF). If the Kubernetes service account is bound to a Google service account, the issuer is `https://accounts.google.com`. Without that binding, the issuer is specific to the cluster, an OpenID Connect (OIDC) issuer of the form `https://container.googleapis.com/v1/projects/PROJECT/locations/REGION/clusters/CLUSTER`, and the token arrives through a projected `serviceAccountToken` volume. This second arrangement follows the WIF with Kubernetes pattern.